**Q: How do I mark a string of text so Claude will cite it? Python, Claude API.**

Wrap it in a document content block and enable citations on that block:

```python
document = {
    "type": "document",
    "source": {"type": "text", "media_type": "text/plain", "data": body},
    "title": title,
    "citations": {"enabled": True},
}
```

Here `body` is your raw text and `title` is the document's name. The `source` object identifies the content as plain text through `"type": "text"` and `"media_type": "text/plain"`. The `citations` setting sits on the document block itself, so when you send several documents, build one such block for each. Put the blocks in the `content` of a user message, and the API response will include structured citation data with Claude's answer.